Suppose Claude Code shows the prompt "Autocompact now defaults to 400k tokens" and you want only the model you're using to adopt the 400K `auto` window. Choose **Apply** for the current model only: the remaining native 1M models retain any saved size, and those that were on `auto` have 1M saved for them. If you want every native 1M model on `auto` and accept losing the sizes you saved, pick **Apply (all models)**.